**Q: We route Claude Desktop on 3P traffic through our own proxy, and it rejects requests it doesn't recognize. Could that break Manual-mode chats in the Claude tab?**

It could. Starting with Claude Desktop 19.39161.1, a Claude tab session in Manual mode asks the inference provider to review Claude's shell commands and the sub-agents Claude starts. If your proxy refuses requests that ask for this review, turns in the Claude tab can fail.

Configure the proxy to pass each request through unchanged. Disabling the review is not an alternative, since no Claude Desktop setting turns it off and it applies even where `autoModeEnabled` is `false`.